**What connects an application to a server's resources**

Defining resources on a Model Context Protocol (MCP) server makes data available, but that step alone does not get the data into an application or into a prompt for Claude. Something has to request each resource, talk to the server, and parse the response. The component that sits between the application and the server and takes on both communication and data parsing is the MCP client, which must be given a way to request and use those resources.